**Questions and answers on the USAFacts Government Data Connector for Claude**

*How does a user call on the connector?*
The user begins a prompt to Claude with "use usafacts" and then asks the question. The instruction applies to any prompt.

*Where do the numbers come from?*
According to the connector's listing in the Claude marketplace, they come from dozens of federal sources. The Census Bureau, BLS and Treasury are the examples it names, and it describes the answers as centered in real data from such sources.

*Does Claude receive only raw figures?*
The listing says there is more than that. The data comes with added context, and the stated purpose of that context is to help Claude interpret and explain the numbers.

*Which tools does the connector provide?*
There are four, listed under these names:

- `call_source_tool`
- `get_source`
- `get_source_tools`
- `list_sources`

*Is every kind of government data included?*
USAFacts does not claim so. It says that it is starting with economic data and that more government datasets are being added over time.

*How can someone check what is covered right now?*
USAFacts points to https://usafacts.org/claude-connector/, where a reader can see the currently available data and find more information about the connector.